An HR trainer has a list of features in Claude's Chat and no idea how to order them into a course for office staff. Anthropic's curriculum for Chat sorts them into three durability levels, based on how long a feature affects your interactions with Claude, each with its own teaching approach.

The Basic level covers iteration, model selection, file uploads and web search. The trainer shows these, then lets people explore with their own tasks.

Next is the Middle level, with Artifacts, thinking and effort, and connectors. Here she pairs creation with format specification and positions higher effort as "when you want Claude to think harder."

The Lasting level covers Projects, custom instructions and memory. She teaches it by showing how a well-set-up Project changes every conversation in it. The levels are a starting point, to be adapted to the features her staff actually use.